PKCE, short for Proof Key for Code Exchange, is meant for public clients, which are apps that can't securely store secrets. The zoom-oauth skill in the partner-built Zoom plugin for Claude says four kinds of Zoom client should use it. Mobile apps can't securely store the client secret. Single page apps (SPAs) have JavaScript that is visible to users. Desktop apps ship a binary that can be decompiled. Client-side Meeting SDK apps run on the user's device. For a backend server, which can keep secrets, the skill marks PKCE as optional while noting that it adds security.